A single Claude Fable 5 equaled an orchestrator setup, where one model delegates work to another, at lower cost in two of Anthropic's search-benchmark measurements. On the full, harder BrowseComp set, it reached the accuracy of the orchestrator configuration measured there for 22% to 30% less. On DeepWideSearch, Fable 5 with the Claude Platform's effort setting at `low` matched an orchestrator with a Claude Sonnet 5 worker for 29% less.